A consultant built a small script for one client that reports which connectors employees are asking for in claude.ai. A second client, a startup that builds on Claude through a Claude Console organization, wants the same report, and the consultant needs to know whether the script will carry over before quoting the job.

It will not. The script calls List Connector Requests (`GET /v1/organizations/connector_requests`), part of the Connectors API. That API is in beta and is available to Claude Enterprise organizations only. Claude Platform (Claude Console) organizations cannot use it, and neither can organizations with HIPAA readiness enabled.

The consultant's first check with any new client is therefore whether the organization is on Claude Enterprise without HIPAA readiness enabled. Where it is, the script can run as long as every request includes the beta header `anthropic-beta: ce-connectors-2026-09-16`.